Dmitri runs CI for his company's repos. The API team already checks endpoint files each time Claude edits one, and they ask him for a safety net at merge time for changes that slip past.

Their check is a Claude Code hook with the matcher `Edit|Write`, which does not fire when a shell command rewrites a file. To cover that gap, the same policy script should run on every pull request. A short workflow does it:

```yaml
name: API policy
on: pull_request
jobs:
  check-endpoints:          # a required check in branch protection
    runs-on: ubuntu-latest
    steps:
      - uses: actions/checkout@v4
      - run: scripts/check-endpoints.sh claims-api/routes/*.py
```

The job checks out the code and runs `scripts/check-endpoints.sh` against every Python file in `claims-api/routes/`, where the hook checks only the file that changed. Dmitri then makes the `check-endpoints` job a required check in branch protection.